**`claude_meetings` (product filter value)**

`claude_meetings` is one of the product surfaces in `BetaAnalyticsProductFilter`, a type in the Claude API's beta Analytics API. It covers work that Claude Meetings runs for the organization rather than for a user account. The value does not capture all such work, because some of it is reported under `claude_code` instead. That portion includes work from before the organization's reports began to show `claude_meetings`.